A university IT technician, Samir, installs the AWS command-line tool in a custom directory on staff machines, and that directory is not on PATH. He deploys Claude Desktop on 3P with Amazon Bedrock and has considered editing PATH on every machine so that the app can locate the tool.

A managed-configuration key handles this directly. `inferenceBedrockAwsCliPath`, shown as "AWS CLI path", takes the absolute path to the `aws` executable. It is a string, available since version 1.13576.0. Left unset, the executable is found on PATH, which suits machines where `aws` is already there.

Samir sets the key to the full location, such as `/opt/tools/aws/bin/aws`. In an MDM profile or the local configuration file, that value needs no approval. Delivered by a bootstrap server, it applies by default only after the user approves it.